**Q: I got a notice saying "Scheduled task skipped a step" after a long meeting. The task is in the Claude tab. What did it skip, and why?**

It skipped the steps that needed your approval. When a scheduled run in the Claude tab of Claude Desktop on third-party (3P) reaches an approval prompt, it waits and notifies you. A prompt that goes unanswered for two hours is declined, and every later prompt in that run is then declined at once. The run goes on without those steps and reports **Scheduled task skipped a step**.

An unanswered prompt also affects your schedule: while it waits, it delays the task's next scheduled run.